**`latest_version_id` and `served_version_id`**

These two fields on a plugin object in the Claude Enterprise Plugins API point to versions of the plugin. `latest_version_id` identifies the newest version, and `served_version_id` identifies the version members are served. A version is immutable, and every upload creates a new one, whether it comes from the API, from claude.ai or from a Git synchronization. The two pointers can differ:

```json
"served_version_id": "pluginver_01Km7tL4pR9xF5sU2zV3jP6q",
"latest_version_id": "pluginver_01Jd5sK2nQ8wE4rT6yU1iO3p"
```